**Reference: the 12 clause categories in review-contract**

The review-contract skill of the Legal Productivity Plugin (GitHub repository anthropics/knowledge-work-plugins) sets a minimum scope of 12 clause categories for every contract review. For each clause, it has Claude assess the terms against the organization's negotiation playbook, or against generic standards, and note whether the clause is present, absent or unusual.

| Category | Key review points |
|---|---|
| Limitation of Liability | Cap amount, carveouts, mutual vs. unilateral, consequential damages |
| Indemnification | Scope, mutual vs. unilateral, cap, IP infringement, data breach |
| IP Ownership | Pre-existing IP, developed IP, work-for-hire, license grants, assignment |
| Data Protection | DPA requirement, processing terms, sub-processors, breach notification, cross-border transfers |
| Confidentiality | Scope, term, carveouts, return/destruction obligations |
| Representations & Warranties | Scope, disclaimers, survival period |
| Term & Termination | Duration, renewal, termination for convenience, termination for cause, wind-down |
| Governing Law & Dispute Resolution | Jurisdiction, venue, arbitration vs. litigation |
| Insurance | Coverage requirements, minimums, evidence of coverage |
| Assignment | Consent requirements, change of control, exceptions |
| Force Majeure | Scope, notification, termination rights |
| Payment Terms | Net terms, late fees, taxes, price escalation |

In the table, IP means intellectual property and DPA means data processing agreement. Assignment appears twice: once as a review point under IP ownership and once as a category of its own. The list is a floor, since the skill says the analysis covers these categories "at minimum."